**Tuning effort on Claude Opus 5: where to begin and where to move**

Effort controls how much Claude Opus 5 thinks, and tuning begins at its default level, `high`. Your own evals decide the direction from there. Step down to `low` or `medium` wherever quality holds; both deliver strong quality at a fraction of the tokens and latency of higher settings, which makes them the primary control for token cost and response time. Step up to `xhigh` when the job is demanding coding or agentic work.